**My export has gaps after rate limiting. Did I handle 429 wrong?**

*On a 429 from the Claude Compliance API, my loop sleeps a fixed five seconds and moves on to the next page.*

Both halves of that need to change. A 429 Too Many Requests response is retryable, but the wait comes from the `retry-after` header, which gives a number of seconds. After that wait, retry the request that failed, and do not advance your pagination cursor (the position marker that says where you are in the results). In Python, inside your paging loop, with `status` and `headers` taken from the response:

```python
if status == 429:
    time.sleep(float(headers["retry-after"]))
    continue  # same cursor, same request
```

Move the cursor forward only after the page has been returned successfully.